A firmware flashing assistant for a factory floor sometimes loses contact with a device mid-job. Its developer looks for a setting that makes the API give up after ten minutes, or a way to ask it which jobs are still in progress.

With async tools, the Claude Messages API does neither. It keeps no connection open during a wait, measures no timeout, and doesn't report which calls are running. It reads a call's state only from the conversation: a `tool_result` with `status: "running"` leaves the call open, and any other `tool_result` is a final result that ends it.

Tracking and waiting therefore belong to the application, which also decides how long to wait for a silent device. To end the flashing call, it sends a final result:

```json
{ "type": "tool_result", "tool_use_id": "toolu_01", "content": "No reply from the device after 10 minutes. Job stopped." }
```